A closed custom tool call in Claude Managed Agents (beta) is one that ended before your application got around to running it, for example after an interrupt. The application should skip such a call. This rule applies in addition to checking `evaluated_permission`, the `allow`, `ask` or `deny` outcome attached to each call, since your code is what executes custom tools.